Marta administers her publishing company's Claude Enterprise organization. A seasonal catalog project has ended, and the group created for its contributors is no longer needed. She wants her project-closing script to remove it.

The Delete RBAC Group endpoint, in the beta part of the Claude API, does this job. RBAC stands for role-based access control, and the endpoint removes one RBAC Group from the organization:

```
DELETE /v1/organizations/rbac_groups/{rbac_group_id}
```

Marta replaces `{rbac_group_id}` with the group's ID. Two limits apply before she automates the call. The endpoint is available only to Claude Enterprise organizations, which her company is. It also cannot delete a group that an identity provider provisioned (source type `"scim"`) while a directory is connected, so her script should leave such groups out whenever the company's directory is connected.